When a Claude Code plugin marketplace has a control or bidirectional-formatting character in its name, two errors are reported. One is the general message for names that imitate an official marketplace: `Marketplace name impersonates an official Anthropic/Claude marketplace`. The other identifies the character problem specifically and reads `Marketplace name cannot contain control or bidirectional-formatting characters`.